During a design review for a recipe-planning server, an engineer suggests a compromise. The team would declare its meal-calendar interface ahead of time, and each tool result would then include a pointer to it.

The authors of MCP Apps, the interactive UI extension to the Model Context Protocol (MCP), looked at this idea. SEP-1865 (created 2025-11-21, Final) calls it resource links: the resources are predeclared, but links to them are returned in tool results. The option was deferred because of gaps in performance optimization.

The accepted design keeps the first half of the engineer's plan and changes the second. The calendar is a predeclared `ui://` resource, and the tool itself references it through metadata, which lets a host prefetch the template before the tool executes. Since the SEP is a historical record, the team should confirm exact requirements in the current specification.